**Why waiting a minute can clear a stalled login refresh in Claude Code**

A claude.ai login renewed by one Claude Code process on a machine gets used by a session that was blocked waiting for it. For that reason a retry after about a minute is the opening move when your session couldn't refresh. Repeated failures call for shutting down the other Claude Code windows and processes before another attempt. Both steps address the message that begins `Could not refresh your login because another Claude Code process is refreshing it`.